Messages that carry a user profile are out of reach for access tokens in the Safety Cases API (beta) on Claude Platform, even when a Safety Case from Anthropic lists them. A tool that tries the read with such a token gets a 404 back. To investigate that message, look in the workspace's Case bucket: when the workspace has one, Anthropic puts the message's Transcript file there.